**Decision guide: which Claude Code parallel feature should you set up?**

*You keep delegating the same kind of side task.* Create a custom subagent. Subagents are workers inside one session that return a summary, and a custom one is a reusable specialist whose available tools you control.

*You have several independent tasks and want to hand them off.* Use agent view, a research preview opened with `claude agents`. From it you dispatch background sessions, watch their state, and attach to one when it needs you. These sessions report their results only to you.

*You want Claude to split a project into pieces and keep the workers in sync.* Consider an agent team, a group of coordinated sessions managed by a lead. Orchestrating one means setting up the lead and its teammates, assigning tasks, and reviewing the work they produce. Agent teams are experimental and disabled by default.

*The job outgrows a handful of subagents, or findings must be checked against each other.* Choose a dynamic workflow, in which a script holds the plan. You can run a bundled workflow or have Claude write one that runs many subagents and verifies their findings against each other. A codebase-wide audit and a 500-file migration are typical cases.

*Parallel tasks touch the same files.* Add worktrees, which give each session a separate git checkout. With them you start Claude in an isolated checkout, control what gets copied in, and clean up afterward. Worktrees support parallel work but are not themselves a way to run agents. Agent teams don't isolate teammates in worktrees, so give each teammate a different set of files.

Whichever option you pick, token usage multiplies when several sessions or subagents run at once.